At an auto repair chain, a diagnostic chat helper condenses long sessions in its own code. After each condensation it suggests parts that the mechanic already ruled out and loses part numbers.

This is client-side compaction, and the recommended instruction for Claude Fable 5.1 requests a summary in `<summary></summary>` tags from which a new context window can continue without redoing work. It names six things to keep:

```text
Summarize the transcript inside <summary></summary> tags. Include relevant information in the summary such that this conversation will be continued by a new context window without needing to redo work or be reprovided with relevant constraints or context. Be sure to preserve: (1) any difficulties or problems that came up, and how they were handled or resolved; (2) any possibilities, options, or approaches that were raised, tried, or set aside, and why; (3) anything that was asked for, decided, agreed, ruled out, or established as a preference, constraint, or boundary — stated exactly; (4) exactly where things stand now — what has been covered, settled, or completed so far; (5) anything still open, unresolved, promised, or expected to happen next; (6) specific details that would be hard to reconstruct — names, numbers, dates, exact wording, links or references — kept exactly.
```

Items 2 and 3 record the rejected parts and the reasons, and item 6 keeps part numbers exact. The instruction is meant for client-side code, since server-side compaction already tells the model what to retain.